**Q: I'm new to measuring this sort of thing. If I watch the Claude Code on Google Cloud ROI webinar, what does it actually compare usage against to show a return?**

It connects usage data to productivity signals. The on-demand webinar "How to control costs and show ROI for Claude Code on Google Cloud" teaches how to show the return on investment (ROI) for Claude Code on Google Cloud by linking how the tool is used to signals like commits, pull requests and cost per commit. Those three are given as examples of productivity signals. Two of them, commits and pull requests, reflect development output, while cost per commit relates spending to that output.